**`org_parent_join_proposal_created` and related activity types**

`org_parent_join_proposal_created` is one of four activity types through which the Claude Compliance API's Activity Feed surfaces organization-membership events. The others are `org_join_proposal_decided`, `org_deletion_requested`, and `org_deleted_via_bulk`. A second way to track membership over time is to call List organizations periodically, following the `next_page` pagination token through every page on each pass.